**One plugin swap, three organizations: a Claude Tag API exercise**

A script replaces a Claude Tag Bundle's plugin list through the Claude Tag API (beta, Claude Enterprise organizations only). The new list drops plugin A and introduces plugin B. Predict the response for three organizations with restricted changes.

Start by classifying the request. A replacement of plugins or repositories is judged by whether it adds or only removes. This one does both, so a restricted organization's request is refused whole, and plugin A stays in the Bundle.

Then find the first restriction that fits, in this order: a restricted compliance configuration, use of a customer-managed encryption key (CMEK), CMEK approved or not ruled out, data stored outside the US, and no enablement for Claude's sessions in the cloud.

**Organization 1 has zero data retention and also uses CMEK.** Zero data retention is a restricted compliance configuration, which ranks first. The response is `403` `compliance_configuration_restricted`. Resending the list with only the removal doesn't help, because that request gets the same `403`, as does every `POST`.

**Organization 2 uses CMEK and nothing ranked higher applies.** The swap returns `403` `compliance_configuration_restricted`, `400` `cmek_operation_unsupported`, or `400` `cmek_not_ruled_out`. A removal-only list can still return `403`.

**Organization 3 is approved for CMEK and stores its data outside the US.** The CMEK approval ranks higher, so the swap returns `400` `cmek_not_ruled_out`. The same response applies to a setup in which Anthropic cannot rule out such a key. A list that only removes plugin A is allowed.

Had the script added or updated a credential or domain entry, the request would count as adding, even if it narrowed or blocked access.